**Worked Example: Running the Quick Probes on a Zoom Video SDK React Native App**

Suppose a developer has a misbehaving React Native app built on Zoom's Video SDK and turns to the preflight runbook in the partner-built Zoom plugin for Claude, found in the anthropics/knowledge-work-plugins repository.

The developer begins with the runbook's first check, the integration surface. The app must be a Video SDK custom session flow, not a Meeting SDK one, and session events rather than meeting semantics must drive its UI and state. JS/native bridge synchronization is also on the list, since the runbook requires that check for wrapper platforms.

Three quick probes, short tests of the main flows, come later in the checklist.

*Probe one* asks whether token issuance and the join flow succeed once from end to end. In this example the join fails immediately. The runbook's fast decision tree gives two explanations for that symptom: the token is invalid or expired, or there is a mismatch in the session fields. The developer inspects both, corrects the fault and repeats the probe.

*Probe two* asks whether audio and video publish-subscribe operations complete with the expected callbacks. Alongside it, the developer reviews the app against the runbook's state rules, which call for reconciling subscribe and unsubscribe transitions across video, audio and share streams, keying participant state by user/session IDs, and treating reconnects and device changes as first-class state transitions.

*Probe three* asks whether the app can leave and rejoin with no leaked listener state or stream state. The developer leaves the session, joins again and looks for anything left over from the first visit.